**The slow first request after a quiet spell**

An application on the Claude API may answer quickly during busy periods and then respond more slowly to the first user who arrives after a pause of over five minutes. That request finds no cached copy of the shared start of the prompt and has to read it cold. The cause is the default lifetime of a prompt cache entry: five minutes, renewed whenever the entry is read.